Farah is writing a Windows command-line tool with no windows or buttons, and it has to stay in a Zoom Video SDK session and react to events without pinning the processor. For a console application like hers, the Zoom plugin for Claude gives a message loop that runs after `joinSession()`:

```cpp
bool running = true;
while (running) {
    MSG msg;
    while (PeekMessage(&msg, NULL, 0, 0, PM_REMOVE)) {
        if (msg.message == WM_QUIT) {
            running = false;
            break;
        }
        TranslateMessage(&msg);
        DispatchMessage(&msg);
    }

    // Small sleep to avoid 100% CPU
    Sleep(10);
}
```

The inner loop takes messages from the thread's queue, where the SDK posts its events. A `WM_QUIT` message ends both loops, and every other message goes through `TranslateMessage` and `DispatchMessage`, which lets the callbacks fire. The `Sleep(10)` after the inner loop keeps the program from using 100% CPU.